**Q: A friend claims Emergent builds in a couple of hours what a freelancer would need two weeks for. Did she get that right?**

She has the claim right, and it comes from Anthropic's case study on Emergent. It states that projects that would traditionally take a freelancer two weeks get built in two hours on Emergent's platform. That platform runs autonomous coding agents built with Claude, which write code, manage databases, handle deployment and debug issues in cloud-based development environments without human intervention. The two-weeks-to-two-hours comparison is the case study's own figure.